A round, in one example approach to hill-climbing a Claude-powered app on an eval, has a set sequence. A fresh analyzer reads the train traces (transcripts of the train cases) and proposes one change. The change is applied, the full set of cases is rerun, and a status table is posted. The example caps the loop at 8 rounds and reserves them for changes big enough to show above the eval's noise floor: a rewritten section or a new rule qualifies, and a reworded line does not.